Jetpost's listing in the Claude marketplace suggests prompts under the heading "Try asking Claude." Three of them are "Send this plan to my team on Jetpost," "Save what we decided today so I can pick it up in ChatGPT," and "What did my team say about the launch note?" They correspond to messaging a team, carrying context to another assistant, and reading teammates' replies through the shared-inbox plugin.